**The 24-hour gap between batch creation and expiry**

Exactly 24 hours separated creation from expiry in the example output of the Claude Cookbook's October 8, 2024 tutorial on the Message Batches API. A batch created on October 8, 2024 at 00:23:58 UTC carried an expiry of October 9, 2024 at 00:23:58 UTC. These timestamps come from the object that `client.beta.messages.batches.retrieve()` returns in the Anthropic Python SDK. The earlier one is stored in `created_at` and the later one in `expires_at`.